# Troubleshooting Get Bundle Repositories (Claude API, beta)

Get Bundle Repositories, `GET /v1/organizations/claude_tag/bundles/{bundle_id}/repositories`, returns the GitHub repositories to which a Claude Tag Bundle grants Claude write access or read-only access.

**The call fails with HTTP 403.** The status alone does not identify the problem, because all four error codes specific to this endpoint share it. Open the response body and read `error.details.error_code`. The specific codes are:

- `api_key_scope_missing`
- `claude_tag_writes_not_enabled`
- `compliance_configuration_restricted`
- `organization_level_scoped_api_key_required`

**The failure carries none of those four codes.** The endpoint can also return the general HTTP errors of the Claude API, as any method can.

**A repository is absent from `repositories`.** Check `read_only_repositories` first. The `repositories` array holds the write grants, and read-only grants have their own array.

**A writable repository is absent from `read_only_repositories`.** This is expected. Write access puts a repository in `repositories` and nowhere else.

**A repository is in neither array.** Two exclusions may explain it. The endpoint does not return access to a personal account's repositories, and it does not return access that Claude's GitHub App is unable to use at the moment.

**A name differs from the one in your own records.** Repositories are returned by their current names, and each entry in both arrays is spelled as GitHub spells it now. Search for the name that GitHub shows today.

**The order differs from a plain sort in your own code.** Each array is sorted by code point after lowercasing. A case-sensitive sort places capitalized names ahead of lowercase ones and can therefore produce a different sequence.